After an agent on the Claude API has its old tool output cleared, two groups of results are still in context: those from calls made at or after the turn when the clearing fired, and those from the most recent few calls before it. Everything older becomes a placeholder. The feature doing this is tool-result clearing, and the number of recent tool uses that it spares is its `keep` value.